"Approaching 5-hour limit." is a usage limit warning in Claude. It appears when a user is getting close to the usage limit that their plan allows within a five-hour session. The message is a warning rather than a block: the blocking error, "5-hour limit reached - resets [time]," comes later, if the user goes on to hit the plan's limit after the warning has appeared.